**Private field plus public getter, Claude Java SDK. Does the JSON key come from the field or from the method?**

From the method. When a class used for structured outputs keeps a field `private` and exposes it through a `public` getter, the SDK derives the schema's property name from that getter. A `private` field `myValue` with a `public` method `getMyValue()` therefore produces the property `"myValue"`.

Getters with unconventional names need one more step: annotate the method itself with Jackson's `@JsonProperty`.

```java
static class Reading {
    private String myValue;
    private String unit;

    public String getMyValue() { return myValue; } // property "myValue"

    @JsonProperty
    public String unit() { return unit; }          // non-conventional name
}
```

The `unit()` method lacks the `get` prefix, which is why it carries the annotation and `getMyValue()` doesn't.